**Q: Our company enforces organization sign-in for Claude Code. If the admin's managed settings can't be read on a Windows laptop, will it carry on using the per-user registry settings?**

No. Claude Code 2.1.247 changed organization sign-in enforcement so that Claude Code exits at start when the administrator's managed settings cannot be read. This holds even if other settings are present, specifically host-supplied settings or per-user Windows registry settings. Their existence does not let the session continue in place of the administrator's settings. So if Claude Code quits at launch on that laptop, one thing to check is whether the administrator's managed settings are readable there.